Saying "new reg just dropped" or asking "does [regulation] affect us" signals that a team wants an AI rule compared with its governance posture. So do requests such as "gap analysis for EU AI Act" or "compliance check against [AI law or guidance]", and so does a pasted block of regulatory text. In Anthropic's ai-governance-legal plugin (anthropics/claude-for-legal on GitHub), these cues are the stated triggers for reg-gap-analysis, the skill intended for a change in AI regulation or the discovery of a regulation that was overlooked.